`stop_details.resumption` shows whether a response can be resumed under Resumable Messages, the Claude API beta with the header `resumption-2026-10-08`. Only the type `available` signals a resume, and new types can be added, so code tests for that exact value. This Python check reads a parsed JSON response:

```python
resumption = response["stop_details"].get("resumption") or {}
if resumption.get("type") == "available":
    token = resumption["token"]
```

A stop at `max_tokens`, `server_timeout` or `pause_turn` can instead report a type such as `unavailable`. A turn left without a token still has a way to be continued.